The `tools` array doesn't change when a tool search conversation in the Claude API moves to its next request. It again lists the tool search tool, such as `tool_search_tool_bm25_20251119` or `tool_search_tool_regex_20251119`, along with every deferred definition, meaning every tool marked `defer_loading: true`. Trimming it down to the tools that Claude has already discovered is a mistake. The API needs the deferred definitions server-side, both to run searches and to expand `tool_reference` blocks, the pointers to discovered tools, into full definitions.